A chemistry student admits to his mentor that he cares more about making things people use than about publishing discoveries, and he worries that this is the wrong answer for a scientist.

The Optimization Function Selection reference in the scientific-problem-selection skill of Anthropic's bio-research plugin says of its value-system questions, which ask what drives a scientist and whose approval matters, that "There are no wrong answers—but alignment matters." It names three things to line up. The project should match the scientist's value system. The evaluation framework (basic science, technology development or invention) should match the project type. Communication should lead with the framework. For this student, the preference itself is fine. His checks are whether his project builds something, whether it is judged by the framework that fits that type of project, and whether his talks and papers open with that framing.